**Q: I'm setting up OAuth for a Zoom Marketplace app. Wouldn't it be simpler to ask for the account admin scopes up front so I'm covered for anything?**

No. The Marketplace Publishing & ISV Guide in the Zoom plugin, a partner-built plugin in Anthropic's knowledge-work-plugins GitHub repository, advises requesting only the minimal scopes the app needs. Scopes are the permissions an app requests through OAuth. The guide treats specific scopes as good and labels `account:read:admin` and `account:write:admin` overly broad:

```javascript
// Good - specific scopes
const scopes = [
  'meeting:read',
  'meeting:write',
  'user:read'
];

// Bad - overly broad
const scopes = [
  'account:read:admin',
  'account:write:admin'
];
```

Excessive scopes also appear first on the guide's list of common reasons a Marketplace app is rejected.